**One way to define every client-side tool in a Claude agent team**

A lead-and-helpers team needs coordination tools (`send_message`, `wait_for_message`, `create_subagents`) plus whatever task tools the developer writes, and each needs a Messages API definition with a name, a description and an `input_schema`. The Python Claude Cookbook recipe "Multi-agent teams under latency pressure and budgets", published September 18, 2026, builds all of them through a single function called `tool`:

```python
def tool(name, description, properties, required):
    schema = {"type": "object", "properties": properties, "required": required}
    return {"name": name, "description": description, "input_schema": schema}

lookup = tool(
    "lookup_record",
    "Look up one record by its key in the records system. Takes a few seconds.",
    {"key": {"type": "string"}},
    ["key"],
)
```